**Leaving browser actions unimplemented**

A call from Claude to a browser action that your driver never implemented doesn't end the run: the SDK returns an error for that call and the run continues. Such actions, called members, are also sent to the API as disabled. This behavior belongs to the beta browser toolset in the Python and TypeScript SDKs, where a custom driver subclasses `BetaAbstractBrowserToolset20260801` and overrides only what its browser can do. Overriding `execute` changes which members go out as disabled. Claude is then offered every member that's on by default, so use `configs` to turn off those the driver can't serve.